**Q: My SKILL.md for a Claude Code plugin is around 1,800 words. I believe that's in the recommended range, but what is it supposed to contain?**

Your length is within the ideal range. The skill-development skill in Anthropic's plugin-dev plugin says to keep SKILL.md under 3,000 words, ideally 1,500-2,000 words. SKILL.md is a skill's main file, and its content is always loaded when the skill triggers. The guide lists five kinds of content to include:

- Core concepts and overview
- Essential procedures and workflows
- Quick reference tables
- Pointers to references/examples/scripts
- Most common use cases

More detailed material belongs in the skill's references/ directory, which is loaded as needed.